The model router in unified Claude is a beta feature for organizations on the Enterprise plan. It picks a model and an effort level for each chat. The router works only in the new unified Claude experience, so it isn't present in the separate chat and Cowork products or in Claude Code. Some organizations can't use it, including those that use zero data retention, a HIPAA-ready configuration, or customer-managed encryption keys.